Seconds after launching a long cataloguing job, a developer at a stamp-collecting marketplace runs her follow-up script against the same session. It quits with no answer on screen. Her read loop stops at the end of a turn, and the turn that ended was the cataloguing job, not her question.

On a self-hosted Claude Managed Agents server, the remedy is to check that the session is idle first. The `ant` CLI follows a session in the terminal and displays its status:

```bash
ant beta:sessions connect sesn_011CZkZAtmR3yMPDzynEDxu7
```

She substitutes her own session ID and runs it where `ANTHROPIC_BASE_URL` and `ANTHROPIC_API_KEY` point at her server. The server's browser console shows the status as well, although sessions started with the server API key are visible there only to administrators.